A spend figure above 100 in a Claude Code status line means you have gone over the spend limit set by your Claude apps gateway; within the limit, the value runs from 0 to 100. That number is `rate_limits.spend_limit.used_percentage`. The time at which the period resets, as Unix epoch seconds, is `rate_limits.spend_limit.resets_at`. Every response carries both, so neither is missing while `spend_limit` (Claude Code v2.1.251 or later) is present.